**Q: How does the tres-report-create skill handle a TRES Finance report it has no table row for?**

Step 1b of this skill in the TRES Finance plugin for Claude Code gives Claude eight steps using tres-mcp tools:

1. Get `exportType`, `entitiesType` and `llmDescription` from `availableReportTypes`.
2. Pick the trigger query from `entitiesType`.
3. Run `introspect(<query>)` for exact argument names and types.
4. Optionally run `build_query(<query>)` for a template.
5. Run `validate_query` on the assembled query before executing.
6. Trigger with the four export parameters (`exportFormat`, `exportName`, `currency`, `outputFormat`), adding timestamps only if the query exposes them.
7. Poll; on errors, apply the error-to-fix table and re-trigger.
8. On `DONE`, return the link and record the working recipe.